Files could be copied out of a Claude Managed Agents (beta) sandbox by a prompt injection through any reachable host. Reading and uploading are not told apart by the environment, so pushing with `git push` or publishing a package works against a permitted host. A credential planted in content the agent reads is usable as well, if a command supplies it. The cause is that environment networking, including the `allowed_hosts` list, decides access per host and never per operation.